# Claude Code in VS Code: what version 2.1.359 added

Claude Code 2.1.359, released on January 5, 2027, extended the VS Code extension in four areas.

**Keyboard focus.** On macOS, the release added Ctrl+Esc as a way to focus Claude. The reason was a conflict with the operating system: recent macOS versions take Cmd+Esc for Game Overlay.

**Cloud sessions.** A cloud session that you open in VS Code may gain newer messages afterward. The release added a "teleport again" link that gets the latest messages, and it applies to a cloud session you opened but haven't continued locally. The Cloud list, where these sessions are shown, gained search by branch and an "Open on claude.ai" button.

**Account and folder context.** For people who work through a Claude apps gateway, Account & usage began to show the gateway's spend limit. For Remote Control sessions, an "Open folder" button was added for a session that ran in another folder on the same computer. The button concerns the machine you are already on.

**Bookmarks and onboarding.** Text selected in the Bookmarks panel gained two actions, Quote and Side question. The Learn Claude Code checklist was added on Bedrock, Vertex, Foundry and gateways, so people who reach Claude through those routes have it too.

A developer on a recent macOS version could, for example, press Ctrl+Esc to focus Claude, find a cloud session by its branch name in the Cloud list, open it, and later use "teleport again" to fetch newer messages before continuing it locally.